**My script lists managed agents on the Claude API and only ever gets 20 back. Can I just ask for 500 at once?**

You can raise the page size, but not to 500. On List Agents (`GET /v1/agents`, part of the Managed Agents beta), the `limit` query parameter sets the maximum number of results per page. Its default is 20, which explains what you see, and its maximum is 100.

```bash
curl "https://api.anthropic.com/v1/agents?limit=100" \
    -H 'anthropic-version: 2026-10-21' \
    -H 'anthropic-beta: managed-agents-2026-04-01' \
    -H "Authorization: Bearer $ANTHROPIC_API_KEY"
```

To retrieve more than 100 agents, make several requests, passing each response's `next_page` cursor as the `page` query parameter of the next one.